Traffic from a weather-briefing newsletter tool doubled overnight, and its developer suspects a scheduled job is firing twice. He opens the audit logs to look for the extra calls to Claude and finds no entries for them.

Claude Models on Google Cloud (Anthropic managed), the `claude.googleapis.com` service, has two audit log types: Data Access and Admin Activity. A route's type is Data Access unless it is stated to be otherwise. The Messages routes follow that default, including `POST /v1/messages`, and so do the message batches, models, files and skills routes.

His newsletter calls therefore belong under Data Access, and Admin Activity is the wrong place to search. Data Access logs also have to be turned on. His next step is to turn them on and then watch the scheduled job's following run for duplicate `POST /v1/messages` requests.